Seven of the eight Anthropic SDKs put the entire response body into the text of the error raised by a refused Admin API call: Python, TypeScript, C#, Go, Java, PHP and Ruby. When you connect your own Google Cloud Storage bucket for Enterprise Frontier Safeguards (beta) in one of them, search that text for `error.details.error_code`. Searching the text won't work in Rust, where the body is absent from it. Rust code gets the value by calling `error_code()` on the API error.